For a follow-up question to build on reasoning that Claude did in an earlier turn, the next Claude Messages API request has to contain that turn's thinking blocks along with its answer text. The way to do this in the Python SDK is to put the full content of the first response into `messages` under the `assistant` role, add the follow-up after it, and send a second request.

```python
client = anthropic.Anthropic()
messages = [{"role": "user", "content": "Is 391 a prime number?"}]

first = client.messages.create(
    model="claude-opus-5-6",
    max_tokens=16000,
    thinking={"type": "adaptive"},
    messages=messages,
)

messages.append({"role": "assistant", "content": first.content})
messages.append({"role": "user", "content": "What about 397?"})

second = client.messages.create(
    model="claude-opus-5-6",
    max_tokens=16000,
    thinking={"type": "adaptive"},
    messages=messages,
)
```